**My chat UI hides every assistant message that contains a tool call. Will users miss anything during a wait?**

*We're adding async tools on the Messages API, and I assumed a `wait` turn has nothing worth showing.*

They can miss text written for them. A call to the wait tool is a normal `tool_use` block with `"name": "wait"` and its own ID, and the same assistant message can hold a `text` block. In the documented example, `claude-opus-5-6` responds with both, and the call's `input` is empty:

```json
{ "role": "assistant", "content": [
  { "type": "text", "text": "The tests are running." },
  { "type": "tool_use", "id": "toolu_02", "name": "wait", "input": {} }
] }
```

Check each block's `type` instead of hiding the whole message. Async tools are supported on Claude Opus 4.8 and newer models.